**Edits disappear after retrying the upgrade prep**

A developer running a language-practice app unpacks a new release, adjusts its configuration, and reruns the preparation commands after an extraction error. Her adjustments are gone.

On Docker Compose, the commands that prepare a new release of self-hosted Claude Managed Agents overwrite two files in the new release's directory on every run: `.env` and `compose.config.yaml`. Before any retry, she should save her edits to those files, and she should retry in the same terminal that she used before.

Which commands to repeat depends on which one failed. Hers was `tar`, the command that extracts the archive, so she fixes the cause and reruns all of the preparation commands. A failure in `keep-names.sh` or `cp` is handled differently: only those two commands are rerun, from the old Compose directory.